**Timeframes and priorities in Claude planning prompts**

Claude searches a connected calendar and email more effectively when the prompt gives clear parameters, namely a timeframe and priorities. The prompt "Plan my week" searches all meetings and emails. The prompt "Plan my week, focusing on client meetings and budget proposal items" tells Claude exactly which calendar entries and email threads to prioritize. Adding a focus of this kind narrows what Claude puts first in the plan.